Grant applications drafted by Claude for a community-theater platform are long, and the PHP backend stores each one after streaming. The developer worries about filing a half-finished application if the stream stops short, and has been checking whether the text ends with a period.

`MessageAccumulator` in the Anthropic PHP SDK gives a direct answer. Using it takes four steps. A static factory method creates it, `accumulate()` takes in each event during the loop, `isComplete()` reports whether the whole message arrived, and `message()` hands back the assembled result.

```php
use Anthropic\Lib\Streaming\MessageAccumulator;

$accumulator = MessageAccumulator::forMessages();
foreach ($stream as $event) {
    $accumulator->accumulate($event);
}
if (!$accumulator->isComplete()) {
    throw new RuntimeException('The stream ended early');
}
$message = $accumulator->message();
```

The completeness check belongs before `message()`, so a stream that ended early raises an exception and nothing partial gets saved.